Spinning up a simulator and testing specific mobile workflows used to be manual, annoying work that a DoorDash engineer had to instrument personally. The company's mobile development team packaged it into skills, so an engineer now calls a skill and lets it run in the background. DoorDash co-founder Andy Fang described this to Anthropic's Boris Cherny in their Office Hours interview to show why he found it really helpful to standardize skills across a whole team.